**Questions and answers for a plant connecting Infor M3 to Claude for Manufacturing**

The answers below reflect the rules in the plugin's ERP connector file, `shared/erp-connectors.md`.

*Why does onboarding ask about a time unit?*
Infor M3 sets the unit for operation times separately for each work center, so the plugin asks instead of assuming. The answer is kept in the plant profile under `### ERP scope`. While it is missing, skills report operation times exactly as read, flag the unit as unconfirmed and do not cost them.

*Are M3 quantities positive or negative?*
Order, delivery and receipt quantities are positive in M3. Only the material plan, read with `MMS080MI_LstMtPlByItmWhs`, shows demand as negative. NetSuite, the plugin's other ERP connector, writes sales order and fulfilment lines negative. The M3 sign rule is recorded per record type in the *Integrity checks* part of `join-keys.md`.

*How does the plugin tell that stock is waiting for inspection?*
It reads `BalanceIdStatus` on the stock balance. A value of `1` marks stock under inspection, `2` marks approved stock and `3` marks rejected stock. Quantities under inspection are not counted as available, and containment for a nonconformance report (NCR) treats them as held already.

*Could a skill change something in M3?*
The M3 server has transactions that release orders, confirm pick lists, change item prices, and approve or change purchase orders. It can also add, change and delete customer orders, and create, hold, split, reschedule and delete work orders. The connector file says that the skills never call any of them.